**Q: Our sync job sends every service account's full desired state to the Claude API on each run, including `"organization_role": "admin"` for accounts that already hold that role. Since nothing changes, a federated token should be fine, right?**

Don't count on it. On the Update Service Account endpoint, `POST /v1/organizations/service_accounts/{service_account_id}`, setting `organization_role` to `admin` may require an interactive credential even when the role is already `admin`. An interactive credential is a user OAuth token or a Console session. The endpoint does accept an `org:admin` OAuth token from a workload identity federation rule in general, but that may not be enough for this value.

When the role isn't changing, omit `organization_role` or send `null`, both of which leave it as it is:

```json
{
  "description": "Deploy automation",
  "organization_role": null
}
```